**Q: I cloned anthropics/commerce-agents and found `merchant-agent/core`. Is the agent's turn loop in there too?**

No, the loops are kept elsewhere. The directory `merchant-agent/core` is the Python package `merchant_agent`, and it holds everything that the merchant agent's three paths agree on. The merchant agent is the Claude-based agent that a business's staff use to run the back office, and Anthropic's repository defines it once and runs it on the Messages API, the Claude Agent SDK and Managed Agents.

The turn loops live in two sibling directories, `runtime-messages-api/` and `runtime-agent-sdk/`. The server for the hosted path is in a third sibling, `managed-agents/`. What stays in `merchant_agent` is the shared material, such as the types, prompt, tool contracts and gates.